A tool runner is a helper that drives the tool-use loop for an application, and the Anthropic Rust SDK for the Claude API does not include one. The `anthropic` crate, which is in beta, leaves that job to the program. The replacement is a manual loop, meaning tool-use code that you write yourself around your message requests. Advice that recommends a tool runner for the Claude API therefore does not carry over to Rust as written.